**Adding a webhook endpoint and seeing the existing ones (Claude API, beta)**

To add a new webhook endpoint for an organization through the Claude API, send this request:

```
POST /v1/organizations/webhooks
```

To see which webhook endpoints the organization has, keep the path and switch the method:

```
GET /v1/organizations/webhooks
```

Creation is therefore the `POST` call and listing is the `GET` call on one shared path. Both belong to the beta organization Webhooks API, where they are called Create Organization Webhook Endpoint and List Organization Webhook Endpoints.